The developer of a real-estate listings tool is writing a parser for an HTTP reply. She sends property blurbs to Voyage AI's `voyage-4` model through the Atlas Embedding and Reranking API, because Anthropic has no embedding model. She needs to pull out the vectors, called embeddings, and log how many tokens each call used.

A request to `https://ai.mongodb.com/v1/embeddings` returns JSON shaped like this, with the vector shortened:

```json
{
  "object": "list",
  "data": [
    {
      "object": "embedding",
      "embedding": [-0.013131560757756233, 0.019828535616397858],
      "index": 0
    }
  ],
  "model": "voyage-4",
  "usage": {
    "total_tokens": 10
  }
}
```

At the top level sit `"object": "list"`, the `data` array, the `model` name and `usage`. Every entry in `data` carries `"object": "embedding"`, an `embedding` array of floats and an `index`. Her parser reads vectors from those entries and takes the token count from `usage.total_tokens`.